**Briefing: technical analysis, news and events in CoinMarketCap MCP**

*What it is.* The Claude marketplace carries a CoinMarketCap plugin that can be added to Claude, under the tagline "Real-time crypto market and on-chain data analysis." Its listing refers to the plugin's tools as CoinMarketCap MCP and presents them as professional tools for comprehensive cryptocurrency market analysis.

*Technical analysis.* A user can perform technical analysis through CoinMarketCap MCP with Fibonacci levels, RSI, MACD and moving averages. Two tools have technical analysis in their names. One is `get_crypto_technical_analysis`, and the other, which adds the word "marketcap", is `get_crypto_marketcap_technical_analysis`.

*News and narratives.* The plugin delivers the latest crypto news along with trending narratives. The tool names that echo those capabilities are `get_crypto_latest_news` and `trending_crypto_narratives`.

*Upcoming events.* Upcoming macro events are the third kind of information that CoinMarketCap MCP provides for staying informed. The tool list has `get_upcoming_macro_events`, and it also has `us_equity_upcoming_event_calendar`, a second tool with "upcoming" in its name.

*Summary of names.* The six tools in this briefing are:

```
get_crypto_technical_analysis
get_crypto_marketcap_technical_analysis
get_crypto_latest_news
trending_crypto_narratives
get_upcoming_macro_events
us_equity_upcoming_event_calendar
```

Four of the six start with `get_`, while `trending_crypto_narratives` and `us_equity_upcoming_event_calendar` do not.